# Why one connector tool asks for approval and another doesn't: a walkthrough for Claude for Government members

Members of Claude for Government often notice that connector tools in Claude Desktop prompt differently. The baseline is that connector actions prompt by default, as do web searches and, in Cowork, requests to add another folder to the session. The cases below explain the differences.

**A Microsoft 365 lookup runs without asking.** From Claude Desktop 20.3155.0, some read-only tools, including those of the Microsoft 365 connector, are exempt from the default prompt.

**Claude can't change anything through Microsoft 365.** The connector stays read-only unless an administrator has selected write permissions under **Access** on the **Microsoft 365** card. That card has no per-tool setting other than **Optional tools**.

**A tool asks every time and offers no lasting approval.** For connectors that an administrator adds, a **Tool policy** sets individual tools on or off. This tool is on, so each use needs approval, and your controls for it are locked.

**A tool never runs.** If an administrator switched it off under **Tool policy**, it is blocked, and you can't override that.

**A tool follows your own choices.** It isn't listed in the connector's **Tool policy**, possibly because the server added it later. With no rule from the organization, your choices determine whether Claude asks first. A tool marked with the **Widget tool** badge is handled as not listed for as long as it is on.

**A widget used a tool without a prompt.** A connector's widgets are able to use unlisted tools without asking the user.